Capping what each member can spend is a different task from reporting what claude.ai projects cost, and it belongs to the Spend Limits API. Getting a CSV file or totals per project or tag without programming has its own home too: claude.ai/admin-settings/usage/projects, the spend by project or tag page, provided that it offers the period you need. In either case a Claude Enterprise organization can skip the beta project and project tag reports of the Usage and Cost Analytics API.